Claude in Chrome carries the same risks as any AI agent that acts in a browser, according to Anthropic, and the chief one is prompt injection. In a prompt injection attack, malicious actors hide instructions in web content such as a web page, an email, or a document. The user may not be able to see these instructions, yet they can redirect Claude to take actions the user never intended.